**Refreshing a long-standing pin**

Your script chose a Claude Enterprise plugin's served version months ago, and you expect administrator saves in claude.ai to stay unserved until chosen. That expectation holds only for pins that count as set through the Plugins API. If the script ran before November 8, 2026, treat its pin as one set in claude.ai. The fix is to choose the desired version through the API once more, which replaces the old pin. The endpoint for that is `POST /v1/organizations/plugins/{plugin_id}`.